**Workshop exercise: grade a draft sublease summary from Claude (Python)**

*Setup.* A developer who uses Claude for legal summarization wrote this Python list of points to extract from a sublease agreement:

```python
details_to_extract = [
    "Parties involved (sublessor, sublessee, and original lessor)",
    "Property details (address, description, and permitted use)",
    "Term and rent (start date, end date, monthly rent, and security deposit)",
    "Responsibilities (utilities, maintenance, and repairs)",
    "Consent and notices (landlord's consent, and notice requirements)",
    "Special provisions (furniture, parking, and subletting restrictions)",
]
```

Imagine a draft summary that names two parties, gives the start date and the monthly rent, and spends three paragraphs retelling the agreement's introduction.

*Task A: find the gaps.* Compare the draft with the first and third strings.

*Answer.* Three parties are requested: the sublessor, the sublessee and the original lessor, so one is missing. The term-and-rent entry asks for four values, and the draft omits the end date and the security deposit.

*Task B: apply two success criteria.* Factual correctness means that the facts, legal concepts and key points of the document are represented accurately. Conciseness means that the document is reduced to its essentials while no important detail is dropped. Does the draft pass?

*Answer.* It fails conciseness in both directions: the retold introduction is padding, and the deposit and end date are important details that were lost. To judge factual correctness, check the stated rent and start date against the agreement itself.

*Task C: explain why the list exists.*

*Answer.* A document has no single correct summary, and without clear direction it can be difficult for Claude to decide what to include. Naming the specific information is how a developer gets optimal results, and it also gave you something concrete to grade against in Task A.